**`claude-haiku-5-5` at a glance**

`claude-haiku-5-5` is the model ID of Claude Haiku 5.5, which Anthropic launched on October 7, 2026 as its most capable model tuned for high-volume and latency-sensitive work.

- Context window: 1M tokens
- Maximum output: 128k tokens
- Thinking: adaptive thinking, with the effort parameter
- Platforms at launch: the Claude API, Claude in Amazon Bedrock, Claude Platform on AWS, Claude Models on Google Cloud (Google managed), and Claude in Microsoft Foundry